**My local edits show up after `/reload-plugins`. Once our Claude Code marketplace is on a git host, do my teammates' installs read the files in place the same way?**

They don't. Users who install a plugin from a marketplace hosted in a git repository or at a URL get a copy of that plugin in the plugin cache.

What you see while developing comes from a different setup. When a marketplace is added from a local directory and the plugin's entry has a relative-path `source`, Claude Code reads the plugin's files directly from that directory, such as `my-marketplace/plugins/`. That is why your edits apply at the next session start or after `/reload-plugins`, with no change to `version`. Don't take that local behavior as a guide to how users of a hosted marketplace receive new versions.